Agent names in Claude Code's agent markdown files gained a restriction in version 2.1.218, released July 22, 2026. A name containing the `:` character was rejected from that release on. The reason given was that the colon is reserved for plugin namespacing, so a name such as `team:reviewer` could not be used in an agent markdown file.